Kenji handles the budget for a startup whose app would have Claude run Python analyses for customers. Before approving the plan, he needs to know what running that code would cost beyond a small pilot.

When Anthropic announced the code execution tool on the Anthropic API on May 22, 2025, it gave organizations 50 free hours of usage per day. Additional usage beyond that daily allowance cost $0.05 per hour per container. The free hours applied to the organization and were counted per day. At those announced rates, if Kenji's company used 70 container-hours in one day, the first 50 would be free and the remaining 20 would cost $1.00. Anthropic directed readers to its documentation to learn more about pricing for the tool, which launched in public beta.